Before submitting his first notebook to Anthropic's example collection, a backend developer named Olumide wonders whether he must open by teaching Python basics and explaining what an API call is.

He does not need to. The cookbook-audit skill in the anthropics/claude-cookbooks repository, which audits Anthropic Cookbook notebooks against a rubric, says cookbooks are not pure tutorials. They assume users already have basic technical skills and API familiarity. In place of beginner lessons, a cookbook clearly states its prerequisites and directs users to the Academy to learn more on topics.

Olumide deletes his introductory lesson, lists the skills a reader needs up front, and points anyone who lacks that background to the Academy.